Claude Docs gained account-free link viewing on Dec 14, 2026, when Anthropic posted the change in the Claude changelog under the Artifacts feature. Most new Claude Docs that are shared with the "Anyone with the link" option now open for people who have no Claude account. A reader outside the author's organization can therefore read the doc without creating an account first. Anthropic's wording covers most new docs, so the change is not described as applying to every doc.